**Recording where a plugin keeps its scripts, templates and config**

To record which files a Claude Code plugin holds and what each is for, an author can write a short tree in the command's Markdown file, wrapped in `<!-- ... -->` as an HTML comment. The tree starts at `${CLAUDE_PLUGIN_ROOT}/`, which stands for the plugin directory, and the plugin-dev plugin's command-development reference fills it with `scripts/analyze.js` (analysis script), `templates/` (report templates) and `config/` (configuration files). That reference names the recommendation "Document plugin file structure".